Between the first and second halves of a wedding speech, a speechwriting site rebuilds its API call from scratch with whatever settings the customer has toggled since. The second call to `claude-opus-5` fails every time.

The site uses Resumable Messages, the Claude Platform beta (header `resumption-2026-10-08`) for resuming a turn with a token. Its request rules determine which fields may change on a resuming request. Going outside them returns a 400 `invalid_request_error` with `resumption_request_changed` in `error.details.error_code`, and the API does not start the turn over.

The code appears when a field, a beta header, the user profile, or a block differs from what the token allows, or when `max_tokens` is too low. A change in key order can count as a difference too. To recover, the developer corrects whatever differs and sends the request again with the same token.